**Memory tool with context editing (Claude API)**

The memory tool lets Claude write details to memory files and read them back later. Context editing, a beta Claude API feature enabled with the `context-management-2025-06-27` header, can clear old tool results from a growing conversation. The two fit together when a long workflow would exceed the context window and Claude still needs information from earlier tool results. Claude stores those details in memory files, then looks them up once the results have been cleared. An agent editing many files, for example, can keep a summary of the changes it has completed.